**If the advice arrives as `redacted`, my agent is getting nothing useful, right? I'm paying for a blank in Claude Managed Agents?**

The agent gets all of it. Redaction in Managed Agents (beta) applies to clients: an advisor model with redacted results, like `claude-opus-5-6`, yields `[{"type": "redacted"}]` on every client surface, while the agent reads the full advice server-side.

Two consequences for your code. An advisor model's policy can change with no change to the API, so handle both `text` and `redacted` blocks, whichever one you see today. And `redacted` blocks only flow toward you. If your client sends an event that contains one, for example by echoing received content back into the session, the event is rejected with a 400 validation error. The advisor feature isn't offered on Amazon Bedrock.